**Where outbound traffic from a Claude Code cloud session goes**

The path that internet-bound traffic takes out of a Claude Code cloud session depends on who hosts the environment. With a self-hosted environment, it exits through your own network boundary. With an Anthropic-hosted environment, it leaves the session's virtual machine (VM) by way of an HTTP/HTTPS proxy that guards against malicious requests, applies rate limiting and prevents abuse. That component is called the security proxy.